Limits that come in under the documented standard figures are expected for some Claude API accounts, specifically organizations that are new or have used the API very little. These reduced limits climb on their own as usage history builds, and they exist to help Anthropic prevent fraud and abuse. An organization seeing them may have started in the Evaluation tier.